Content from a doc made with Claude Docs can end up in an outside invitee's chat, and short facts from it may be saved to that person's memory. This occurs when someone invited by email has their own Claude work on the doc, which they may do within their granted access. A Team or Enterprise Owner who wants to stop it won't find a dedicated switch. The control to turn off is Email invitations outside your organization, which shuts out both the invitee and their Claude.